**Three Anthropic experiments on changing a Claude conversation midway, in date order**

Findings about mid-conversation changes on the Claude API come from different setups, and each applies to its own models.

**August 24 and 25, 2026: session cost.** A triage agent ran on Claude Sonnet 5 with the 5-minute prompt cache. Some arms began at low effort, then switched to default effort and added a tool. Compaction, which summarizes context at a token threshold, set the schedule. Changing on the first request after the first compaction cost $0.75 per session, and changing at requests 12 and 17 cost $0.95. Staying at default effort unchanged cost $0.81. Changing on the request that triggered compaction cost $0.92, because its summarization pass wrote the 81,000-token context rather than reading it ($0.21 versus $0.04).

**October 20, 2026: cache reads and writes.** Claude Fable 5.1, Claude Opus 5.5, Claude Sonnet 5.5, and Claude Haiku 5.5 each received two conversations of about 101,000 tokens on the Messages API, with matching results. The settings were no tools, adaptive thinking, default effort, the 5-minute cache, a breakpoint on the system prompt, and automatic caching.

**November 9, 2026: rejected requests.** This Messages API run covered Claude Opus 5.5 and Claude Fable 5.2, with caching off, adaptive thinking, `high` effort, one tool, `tool_choice` at `none`, and `prefix_mismatch_behavior` at `"error"`. A request of about 55,700 tokens passed the 50,000-token compaction trigger. In the conversation with no compaction, adding a tool to `tools`, rewording the system prompt, and deleting a text block from an earlier user turn each got a 400 error. Each kind of conversation was run once per model.